Server tools (`web_search`, `web_fetch`, `code_execution` and `tool_search`) usually leave a Claude API application with two tasks: enable the tool in the request and read the final answer. Anthropic runs the code, so the application normally takes no part in the execution loop. There are two main exceptions. The loop may pause, which the response marks with `pause_turn`, or Claude may also call a client tool, one that the application runs, in the same turn.